**I figured Anthropic's software contained no open source code at all, so its consumer terms wouldn't mention open source licenses. Right?**

That assumption is mistaken. In the Consumer Terms of Service update effective April 15, 2024, Anthropic clarified that its software may include open source software. The update also described how open source license terms interact with the Consumer Terms of Service. Anthropic's Claude Help Center summary reported that this description was in the terms, but it did not spell out the interaction itself or name specific open source components. Anyone who wants the precise language needs the updated Terms of Service, which Anthropic encouraged users to read in full.